**Does the TestDino plugin have anything for milestones? I mostly want Claude to look them up and maybe edit them.**

Yes. The TestDino plugin in the GitHub repository anthropics/claude-plugins-community includes a skill named `testdino-releases`. It is meant for cases where a user wants to browse, inspect, create, or update releases in a TestDino project, and its description refers to these as releases/milestones, so milestones fall within its scope. Four tools are covered: `list_releases`, `get_release`, `create_release`, and `update_release`. The first two handle looking releases up, and the other two handle changing them, which matches both parts of what you described.